Wind-farm inspections generate a lot of paperwork: a Claude agent writes a separate findings file for every turbine. The developer collecting them has started sketching a loop that requests one batch of results after another and keeps track of where it left off.

That bookkeeping is unnecessary in the Anthropic Go SDK. `client.Beta.Files.ListAutoPaging` returns an iterator that deals with pagination on its own, here scoped to a Claude Managed Agents session (one agent run). Three methods drive it. `Next()` advances and serves as the loop condition, `Current()` hands back the file at the present position, and `Err()` is checked after the loop finishes to catch a listing error.

```go
files := client.Beta.Files.ListAutoPaging(ctx, anthropic.BetaFileListParams{
    ScopeID: anthropic.String(session.ID),
    Betas:   []anthropic.AnthropicBeta{anthropic.AnthropicBetaManagedAgents2026_04_01},
})
for files.Next() {
    f := files.Current()
    fmt.Printf("%s %q\n", f.ID, f.Filename)
}
if err := files.Err(); err != nil {
    panic(err)
}
```